**Which page in the Claude Console generates an API key?**

*I'm signed in and my credit is sorted. Where do I click to get the actual key for the Anthropic API?*

Open the API keys page in the Claude Console and click Create key. A dialog follows, which you fill in. Its fields can include Name, Expires, Linked account, and Scope, though your organization and role determine which ones appear. The Console may also ask where your code runs before it shows the dialog.

Once the key is created, copy it immediately, because the Console shows it in full only one time.